`phases` is the list of stages on `workflow_run.created`, the first event of a workflow run (one execution of an agent-written program) in Claude Managed Agents (beta). Each entry has an `id`, a `name` and a `description`:

```json
"phases": [
  {
    "id": "wrph_01Kd3a1f3",
    "name": "Read the contracts",
    "description": "Reads each contract for the clause."
  },
  { "id": "wrph_01Kd3b7c9", "name": "Reconcile the findings", "description": null }
]
```

Later phase events, such as `workflow_run.phase_started`, name a phase by `workflow_run_phase_id`. That value is one of these `id` values, but the API doesn't guarantee it.